Click accuracy improves when Claude already knows its target as it reads a screenshot, according to Anthropic. For the Claude 4.6 family and Claude Opus 4.7, a developer arranges this by putting the `text` block ahead of the `image` block in the message's content array. The reverse arrangement is marked as not recommended:

```python
# NOT RECOMMENDED — image first, then text:
content = [
    {"type": "image", "source": {"type": "base64", "media_type": "image/png", "data": screenshot_b64}},
    {"type": "text", "text": "Click on the Submit button"},
]
```

Swapping those two blocks gives the text-first order recommended in "Best practices for computer and browser use with Claude", published May 13, 2026.